**Does the Managed Agents event stream replay history when I connect? I figured order wouldn't matter.**

Order matters. A Claude Managed Agents session stream delivers only the events that occur after it opens, so anything emitted earlier doesn't arrive on it. The fix is the stream-first pattern: open the stream, then send the message while the stream is live. In TypeScript:

```typescript
const stream = await client.beta.sessions.events.stream(session.id);
await client.beta.sessions.events.send(session.id, {
  events: [
    {
      type: "user.message",
      content: [{ type: "text", text: "Review the auth module" }],
    },
  ],
});

for await (const event of stream) {
  console.log(event.type);
}
```

A stream can also fail, or end with no error before the turn is over. Reconnect until you read the status event that ends the turn.